A cap of $2,000 USD needs a price basis before anyone can tell when it has been reached. In self-hosted Claude Managed Agents, that cap governs risk detection: its checks, which review sessions through calls to Claude Haiku 5.5, stop when a day's spend arrives at the figure. The basis used to measure that spend is list prices.